**Decision guide: choosing tool categories for an Agent SDK workshop breakout**

In Anthropic's Agent SDK workshop (`anthropics/agent-sdk-workshop`, Python), a breakout agent gets its tools from the categories listed in `TOOL_CATEGORIES` in `config.py`. The complete set of choices is `schedule`, `knowledge`, `support`, `ops`, `code` and `memory`. Start from the job the agent has to do.

**The agent acts as a chief of staff or executive assistant.** Choose `schedule`. Its three tools are `get_calendar`, `find_meeting_slot` and `draft_email`, and its data comes from `calendar.json`.

**The agent does SRE work or responds to incidents.** Choose `ops`, the largest category, with five tools: `get_service_status`, `query_metrics`, `get_recent_alerts`, `search_runbooks` and `read_runbook`. They draw on `services.json`, `alerts.json` and `runbooks.json`.

**The agent explores a codebase.** Choose `code`, which offers `list_files`, `read_file` and `search_code`. It is not tied to a particular JSON file and can read from any directory.

**The agent should improve over time.** Add `memory`, whatever the agent's main job is. It provides `save_memory` and `list_memories`, and it writes to `memory_store.json`.

**The agent handles customers or cites internal docs.** Customer support and account management point to `support`, and citing internal documents points to `knowledge`.

Because `TOOL_CATEGORIES` is a list, needs can be combined. An on-call assistant that investigates alerts, looks through a codebase and keeps notes for later would use:

```python
TOOL_CATEGORIES = ["ops", "code", "memory"]
```